`github_repository` mounts in a cloud sandbox make a repository's skills available to a Claude Managed Agents (beta) agent in two stages. At session start the agent is shown the name, description and sandbox path of every skill discovered in the root `.claude/skills` directory. Later, when a task matches a skill, the agent reads that skill's `SKILL.md` along with any scripts or resources it ships. The file uses the same format as uploaded custom skills.